**Q: Put `Bash(curl *)` on `ask` in `builtinToolPolicy`. curl runs, no prompt. Why?**

Two causes are worth checking in Claude Desktop on third-party deployments. The first is precedence. For rule-style entries like `Bash(curl *)`, Claude Code managed settings usually win if `parentSettingsBehavior: merge` isn't set. A bare tool name such as `Bash` still applies in that situation.

The second is the app version. Older versions of Claude Desktop drop these rules, and the tool then runs without asking for approval. Update every device before you depend on rule-style entries in `builtinToolPolicy`, the key that sets approval requirements for built-in tools.